**An inflated estimate that quietly removes a candidate**

Suppose a developer multiplies a new Claude tier's token prices by the baseline's token usage, and that baseline ran at a different effort from the low setting being priced. The estimate for the low-effort cell comes out too high by about the effort ratio. The tier may then be screened out of the cost-search grid with no failed run to reveal the mistake. The remedy is a low-effort profile or, lacking one, the baseline profile scaled down by the measured round-0 effort ratio. This requirement of the cost-plausibility screen is called effort matching.